**What exactly is in the "defect-search" test that Anthropic's cost numbers come from? Is it a public leaderboard?**

It is an Anthropic-internal benchmark, built to measure work that is larger than one context window. The corpus holds about 22 million tokens drawn from 14 public Python package sources and is divided into 201 parts. Anthropic planted 130 defects in it, and grading is deterministic. Every configuration ran ten times on Claude Managed Agents, between October 27 and November 4, 2026. Two numbers are reported for each configuration: mean F1, a score that combines precision and recall, and mean cost per run in USD. The Python packages are public, but the benchmark itself is internal.